An aquarium's visitor assistant answers questions from the staff's species fact sheets and names the sheet behind each answer. The team built it against the Claude API in July 2025 and was adding a Vertex AI deployment in late August. A reviewer asked whether the opt-in value `search-results-2025-06-09` had to be copied into the new code.

It did not. That value was the beta header for search result content blocks, the feature that gives retrieval-augmented generation (RAG) applications natural citations with proper source attribution. On August 8, 2025, the blocks came out of beta on the Claude API and Vertex AI, and the header stopped being required on those two platforms. The team could omit it from both deployments. The August 8 change did not name Amazon Bedrock; the blocks became available there with no beta header on November 21, 2025.